A travel booking site already gets its web certificates from a public provider that browsers trust. The developer linking Claude to the internal fare-rules service reasons that the same provider's root would be the simplest thing to upload, since nothing new would have to be created.

Anthropic refuses a publicly trusted root as the certificate authority (CA) for an MCP tunnel in Claude Enterprise. The type requirement calls for a private, self-signed root, and a publicly trusted root doesn't meet it. This differs from the other kind of CA that misses the requirement: an intermediate CA uploads without an error, and then each request fails when the tunnel has no other CA.

The travel site's developer should create a private, self-signed root dedicated to the tunnel, using ECDSA P-384 as the key for the new CA, and upload that certificate.